Two clusters serve an online pharmacy-supplies catalog, and a product-description writer is about to launch on both. One cluster runs spire-controller-manager and the other does not. The engineer asks how to give the new service an identity on each.

To call the Claude API through Workload Identity Federation, the service needs a SPIRE registration entry mapping its runtime selectors to a SPIFFE ID, its identity URI. On the cluster without the controller, a command creates it:

```bash
spire-server entry create \
  -spiffeID spiffe://prod.example.com/ns/inference/sa/worker \
  -parentID spiffe://prod.example.com/spire/agent/k8s_psat/prod-cluster/NODE_UID \
  -selector k8s:ns:inference \
  -selector k8s:sa:worker
```

`NODE_UID` is replaced with the node's UID. That `parentID` covers a single node, and parenting to a node alias covers every node. On the cluster running spire-controller-manager, the entry can instead be declared with the `ClusterSPIFFEID` custom resource.